**Designing a table for stored agent conversations**

Hannah, a research engineer, wants to load old agent conversations into a database to study how her lab phrases requests. She needs to know which columns to create and which value can identify a row.

In the Python Agent SDK, `get_session_messages()` returns a list of `SessionMessage` objects, one for each message of a past session. Each has six properties. `type` is the role, either `"user"` or `"assistant"`. `uuid` is a unique message identifier, which suits her key column. `session_id` identifies the session. `message` is the raw message content, typed `Any`. `parent_tool_use_id` and `parent_agent_id` are both `str | None` and describe messages from subagents; `parent_agent_id` requires Python Agent SDK 0.2.140 or later.

```python
from claude_agent_sdk import get_session_messages

rows = [
    (m.uuid, m.session_id, m.type, m.message)
    for m in get_session_messages("550e8400-e29b-41d4-a716-446655440000")
]
```